A newly hired chief technology officer at a furniture retailer is asked by the board for the one right way to run Claude on AWS. She expects a single recommended setup that she can copy into her plan.

Anthropic's on-demand webinar "Enterprise Transformation with Claude on AWS: Paths to Production" says that no such answer exists: "There's no single path to running Claude on AWS." According to the webinar, what a company builds depends on three things: what its compliance team needs, what its engineers are already using, and how many people across the company need access.

She therefore has three questions to settle before naming a setup. The compliance team can state its requirements, the engineering leads can list their current tools, and department heads can count who needs access. The webinar then walks through the multiple ways to get there.